At an investment research shop, a developer blocked the Confidential label for uploads to Claude, yet a workbook carrying one of its sublabels went straight through. The blocklist held only the parent label's GUID.

The shop uses Inference hooks on Claude Enterprise, where an AI security server allows or denies uploads through file checks (beta). When the file frame, the message describing one upload, has `sensitivity_labels.type` set to `found`, its `labels` field lists up to 16 Microsoft Purview sensitivity labels. The server compares every `label_id` with the GUIDs of the labels it blocks and returns a deny on a match.

A file names only the label that was applied to it. The workbook therefore reported the sublabel's GUID, which the list lacked. The fix is to add each sublabel's GUID to the blocklist. Microsoft's guide "Create and configure sensitivity labels and their policies" shows how to list them.